**Q: Testing prompt caching on the Claude API with a send-it-twice script. What should it print?**

All four usage meters, for the first request and for the second:

- `input_tokens`: regular input
- `cache_creation_input_tokens`: input written to the cache
- `cache_read_input_tokens`: input read from the cache
- `output_tokens`: generated output

That makes eight numbers in total. This kind of script is called a cache probe, and its two requests are byte-identical. The deciding value is the second request's `cache_read_input_tokens`, but print the full set for both calls anyway, so that you can see cache writes, cache reads and regular input side by side instead of a lone pass or fail.